**Facebook Ads by Markifact: an overview**

Facebook Ads by Markifact is a plugin in the Claude marketplace for people who want to create, manage and report on Facebook Ads from within Claude. Markifact makes the plugin, and the marketplace files it under two categories, Marketing and APIs.

The marketplace listing attributes the campaign work to what it calls Markifact's Facebook Ads MCP. By the listing's account, this MCP builds campaigns, ad sets and ads for both Facebook and Instagram. It also manages four things: budgets, bids, audiences and creatives. The listing attaches one condition to these changes, in these words: "Every change waits for your approval."

Three items are included with the plugin. The first is a connector named Markifact, which connects to api.markifact.com. The other two are components named `facebook-ads` and `getting-started`.

A developer tier is also shown on the listing, and for Facebook Ads by Markifact that tier is Verified. The marketplace defines the label this way: "Verified plugins come from developers whose identity Anthropic has verified." The definition concerns who the developer is, so for this plugin it means that Anthropic has verified the identity of the developer behind it.